**Running one test file and getting fix suggestions**

A QA engineer on a JavaScript project keeps running a single test file, copying the failures, and pasting them into Claude Code with a plea for help. He wants the run and the analysis in one step. The "Testing Pattern" in the command-development skill of the plugin-dev plugin (anthropics/claude-plugins-official) is a slash command built for that.

It declares `argument-hint: [test-file]`, which documents the expected argument for autocomplete, and `allowed-tools: Bash(npm:*)`, which scopes shell access to npm. The first argument typed after the command fills `$1`, and ``!`npm test $1` `` executes inline so the output becomes context before Claude handles the prompt. The closing line asks Claude to analyze the results and suggest fixes for failures.

```markdown
---
description: Run tests for specific file
argument-hint: [test-file]
allowed-tools: Bash(npm:*)
---

Run tests: !`npm test $1`

Analyze results and suggest fixes for failures.
```